"Please run in the same region as our other services," reads the system prompt of an esports-statistics agent on Claude Managed Agents. The developer added the sentence hoping to choose where the model runs, but that choice is made in the agent's configuration.

The setting is `inference_geo`, added to Claude Managed Agents on August 7, 2026, to control where model inference runs for an agent. It goes inside the agent's `model` object when the agent is created, which pins the inference geo (the location of inference) for that agent. The developer deletes the prompt sentence and sets the field there.

A tournament-weekend run that should use a different geo doesn't need a second agent, because a single session can override the agent's `inference_geo`. The Data residency documentation lists the available geos and their pricing.